**`allowManagedHooksOnly` and a developer's `disableAllHooks`**

`allowManagedHooksOnly` is the setting an admin uses to stop developers' own Claude Code hooks from running next to the hooks delivered from the Enterprise Admin Console. Without it, a developer's hooks also run. `disableAllHooks` in a developer's own settings has no power over the console: the organization's hooks keep running. Hooks are commands that Claude Code runs on the developer's computer, and console delivery of them requires Claude Code 2.1.336 or later.